Interface wording such as microcopy, error messages, empty states and CTAs (calls to action) can be drafted from scratch or checked after someone else has written it. Anthropic's Design plugin handles both tasks, for any interface context, with one slash command, whose argument is the context to write for or the existing text to review:

```
/ux-copy <context or copy to review>
```

The command is the ux-copy skill, found at design/skills/ux-copy/SKILL.md in the GitHub repository anthropics/knowledge-work-plugins.